Sending a Zoom Team Chat message as a user takes two pieces of work, according to the Team Chat get-started guide in the Zoom plugin for Claude (Anthropic's knowledge-work-plugins repository). First, the developer implements the OAuth code flow. Second, the integration makes the send request with a bearer token. This path is the user type, built on the Team Chat API, and the request goes to this endpoint:

```
POST /v2/chat/users/me/messages
```